# Reading Claude model IDs found in a shared log

Suppose several services write to one log, and an engineer finds these four Claude model strings in it:

```text
claude-haiku-4-5-20251001
claude-haiku-4-5@20251001
anthropic.claude-haiku-4-5-20251001-v1:0
anthropic.claude-opus-4-6-v1
```

The first clue is whether a date appears. On the Claude API, models released before the Claude 4.6 generation follow `claude-{name}-{major}-{minor}-{YYYYMMDD}`, where the eight digits are the snapshot date. From the 4.6 generation onward the pattern is `claude-{name}-{major}[-{minor}]`, with no date. Line one is therefore Claude Haiku 4.5 in the Claude API's dated format.

Line two names the same model and date but joins them with `@`. That separator belongs to Claude Models on Google Cloud (Google managed), which writes pre-4.6 models as `claude-{name}-{major}-{minor}@{YYYYMMDD}`. The `@` helps only with these older models: for the 4.6 generation and later, the Google-managed offering uses the Claude API format unchanged.

Line three opens with `anthropic.` and closes with `-v1:0`. This is how Amazon Bedrock's `bedrock-runtime` endpoint writes a dated model: `anthropic.claude-{name}-{major}-{minor}-{YYYYMMDD}-v1:0`. The string is a base ID. An actual call needs an inference profile prefix, such as `global.` or `us.`, in front of it.

Line four is also an Amazon Bedrock ID, this time without a date. The general rule for the 4.6 generation and later is `anthropic.` followed by the Claude API ID, which gives `anthropic.claude-opus-4-8` for Claude Opus 4.8. The trailing `-v1` in the logged string is correct, because Claude Opus 4.6 is the last Bedrock model ID to include it. Anthropic dropped the suffix starting with Claude Sonnet 4.6, whose ID is `anthropic.claude-sonnet-4-6`.